A data analyst named Kofi wrote a Claude Code mod that saves a plot to disk and points the pane at the file's path. It looked fine on his setup. Colleagues on iTerm2, one who lives in tmux, and another using the Desktop app all report a dimmed description and no plot.

The cause is how the picture reaches the `Image` element, the mod element that draws a PNG or raw pixels. An `Image` with a path in `source.file` shows only its `alt` text in iTerm2, in tmux, and in the Desktop app.

To show the picture in those places, the mod must pass the picture itself as base64, in `source.png` or in `source.rgba`. Kofi should encode his plot as base64 and put it in `source.png`. His iTerm2 and tmux colleagues must still meet their own requirements, such as fullscreen rendering in iTerm2.